**We have two queues to automate with the Claude API. One is a handful of storefront categories. The other has a long list of categories that only our specialists really understand. Same model for both?**

Not necessarily. Picking a model for ticket routing means trading off cost, accuracy, and response time, and your two queues may land in different places.

The storefront queue matches Claude Haiku 5.5 (`claude-haiku-5-5`), the fastest and most cost-effective current model, which suits ticket routing in general.

The specialist queue shows two of the three conditions under which you may opt for the larger Sonnet model: a need for deep subject matter expertise and a large volume of intent categories. The third condition is complex reasoning. Sonnet is an option in those cases, not a requirement, so weigh it against your cost and speed needs.